**Two setup steps before joining a Zoom Video SDK session on macOS**

Before the session is joined, two setup lines run on the SDK object in the Zoom plugin's macOS session join example, which is written in Swift for the Zoom Video SDK. One initializes the SDK, and the next assigns the enclosing object as its delegate:

```swift
try videoSDK.initialize(with: initParams)
videoSDK.delegate = self
```

Only then does the example enter the session, supplying three arguments (session name, user name and video token) to `joinSession`:

```swift
try videoSDK.joinSession(sessionName: sessionName, userName: userName, token: token)
```